A prototype that barely works can still prove a concept, and that is how one ad tool at Anthropic got its start. To cut the repetitive copying and pasting involved in making ad variations, growth marketer Austin Lau directed Claude Code to Figma's existing API docs. Working from that documentation, Claude researched the problem on its own and produced an early version for Lau to try out. The rough build confirmed his idea and eventually became a functional product: his Figma plugin for ad creative variations, described in an Anthropic article dated January 26, 2026.